**Hourly agent, budget amount `"2000"`. So my worst case for the whole day is that one number, right?**

It isn't. On a Claude Managed Agents scheduled deployment (beta), the optional `budget` is not a running total shared by all runs. The deployment copies the cap onto each session it starts, and every session gets the full amount for itself.

The amount is in cents, so `"2000"` means each run can spend up to about $20 USD. An hourly schedule starts 24 runs a day, which puts the daily worst case near 24 × $20, or about $480. Nothing in the deployment's budget adds up spend across those runs, so estimate total exposure by multiplying the per-run cap by how often the schedule fires.